Setup tokens are retired in the final step of switching a Claude Enterprise MCP tunnel to a certificate authority (CA) that setup added, together with the old CA. An Owner (Owner or Primary Owner) goes to **Setup tokens** on the tunnel's page in claude.ai and revokes each token that you got for this install, skipping any already revoked. Helm installs have one more task: deleting any `tunnel-setup` Secret, the Kubernetes Secret that stores the token.